# How to remove Claude Code worktrees that stay on disk

Claude Code can run a session in a git worktree, a separate checkout that by default lives under `.claude/worktrees/<name>/`. Two kinds of session leave their worktree on disk after you exit: a session started with `--worktree --tmux`, and a non-interactive run with `-p`. You remove these worktrees with git.

1. **On Windows, check your Git version first.** If the worktree contains an NTFS junction, a link to another folder, update to Git for Windows 2.54 or later before removing it. Older versions can also delete the files in the folder that the junction points to.
2. **Remove the worktree.** For one named `nightly-lint`:

   ```bash
   git worktree remove .claude/worktrees/nightly-lint
   ```

3. **Unlock it if git refuses because the worktree is locked**, then repeat the removal:

   ```bash
   git worktree unlock .claude/worktrees/nightly-lint
   git worktree remove .claude/worktrees/nightly-lint
   ```

A worktree can also survive an ordinary interactive exit. If Claude Code finds another session in the worktree, the worktree and its branch stay even though you chose removal. In that case, follow the `Worktree kept at` message that Claude Code shows.

Removing the directory doesn't stop you from resuming the session that used it. When the worktree directory no longer exists, Claude Code resumes the session in the directory you launched Claude from, tells you the worktree is gone, and clears the session's worktree binding, its link to that worktree.